"Active (verification required)" is the status that Claude Platform lists for Claude Mythos 5.2. The model is active, but its use is limited to organizations that Anthropic has verified. Requesting access means applying to a verification program, and because Anthropic has more than one, the organization picks the program that covers its own use case. The Cyber Verification Program is among these programs.